**Do I still mark customers as eligible if they apply to Anthropic?**

*Our runbook says: check eligibility, create and mark the user profile, wait for approval. Now our customers will be applying to Anthropic for Enterprise Frontier Safeguards (EFS) themselves. Same runbook?*

No. Those three steps are replaced by a five-step flow:

1. Create a user profile if the customer has none.
2. Send the customer "Apply from a vendor's link", plus an enrollment link when one is needed.
3. Check the profile's feature statuses on a schedule.
4. Set up the customer's bucket and key.
5. Add the user profile ID to every Claude API request.

Until step 5, serve the customer as a customer without EFS.